A solutions architect for a job-description writing tool is building a table of what changes when Anthropic's safeguards program is offered through Claude Platform on AWS or Claude Models on Google Cloud (Anthropic managed). The initial setup rows are done, and the architect wonders what else belongs.

Four more areas differ for Enterprise Frontier Safeguards (EFS) on those platforms:

* **Internal organization:** for the company's own team's work, contact the Anthropic account team instead of using the Verification Portal.
* **One user profile for the whole application:** ask the account team before creating any user profiles.
* **A customer's own bucket and key:** get the steps from the account team before the customer creates anything.
* **Eligibility list:** download it with the API from a Claude Platform organization that is approved to offer EFS and has accepted the EFS terms, or have the account team send the file.